**Troubleshooting Claude's citations on Vertex AI**

Citations are the references Claude attaches to an answer to identify supporting passages in documents the application supplied. They are requested by putting `"citations": { "enabled": True }` (Python syntax) and a `title` on a document block. The entries below cover surprises that follow.

**Symptom: display code that expected a simple string stopped working.**
Enabling citations makes the response more complex. Claude returns structured content that includes citation information in place of simple text. Update the code to process that structure.

**Symptom: it is unclear what to read from a PDF citation.**
A citation for a PDF has five fields: `cited_text`, `document_index`, `document_title`, `start_page_number` and `end_page_number`. To show users the supporting quotation, read `cited_text`, which is the exact text Claude is referencing from the document.

**Symptom: there are no page numbers in the citations.**
Check the document's `source`. If its type is `text` and its media type is `text/plain`, this result is expected. Plain text documents return `CitationCharLocation` objects, which locate the passage by character positions within the text. Use those positions to highlight the precise sentences or paragraphs Claude drew on.

**Symptom: the document name shown in citations means nothing to users.**
That name comes from the request. The `title` field on the document block sets it, and citations repeat it. Replace an internal label with a readable one, such as `earth.pdf` for a PDF or `earth article` for a text document.